**Hiding rarely used tools from Claude until they are needed**

*I'm new to building agents. Mine has about 25 tools now, and Claude barely touches most of them on a given request. Can I stop Claude from reading all of them every time?*

Use tool search. It is meant for agents that have 10 or more tools when most of those tools aren't needed in every request, and your agent matches that description. Each tool comes with a definition that tells Claude what the tool does. Tool search leaves those definitions out of what Claude reads until Claude looks a tool up. The cost is a little speed, since the lookup has to happen before Claude can use the tool, so leave the tools Claude uses in almost every request loaded.